A record label's tool shows "bad label" whenever marking a Claude project fails. Staff respond by retyping the text, which sometimes helps and sometimes changes nothing. The developer wants a message that tells people whether retyping is worthwhile.

Two `400` codes from project tags, a beta feature of the Admin API, make that distinction, and both are found in `error.details.error_code`. A tag pairs a tag key, such as "artist", with a value, such as a band's name. The code `invalid_tag_value` concerns the value: it breaks one of the rules for values, and sending a value that follows the rules is the fix. The code `tag_key_archived` concerns the key itself, which is archived. The tool can ask for corrected text on the first code and report the archived key on the second. Neither error says which tag caused it.